A portfolio manager who wants to see current exposures and what is driving profit and loss (P&L) during the trading day can ask Claude in plain language, provided Claude is connected to Omega Point. The exploration draws on the latest intraday update. In its Claude marketplace listing, Omega Point names this capability of its connector "Intraday positioning."